**Q: To keep my code tidy I was going to set the Skills beta once on the client through `default_headers`. That's harmless for my other calls, isn't it?**

It is not harmless. The CLAUDE.md of the Skills cookbook in anthropics/claude-cookbooks warns that putting the Skills beta in the client's `default_headers` affects all requests and requires code execution on every one of them. Its fix is to pass the betas on each request through the `betas` parameter.

```python
# Wrong (affects all requests)
client = Anthropic(default_headers={"anthropic-beta": "skills-2025-10-02"})

# Correct (per-request)
response = client.beta.messages.create(
    betas=["code-execution-2025-08-25", "files-api-2025-04-14", "skills-2025-10-02"],
    ...
)
```